Hand-built HTTP requests to the Claude API that use an OAuth token must place it in the right header. If such a request comes back as 401 `authentication_error`, look at where the token was put, because sending it through `x-api-key` is one of the causes of that error.

```
Wrong: x-api-key: <token>
Right: Authorization: Bearer <token>
```

The header to use for an OAuth token is `Authorization: Bearer <token>`.